`calculateMonthlyUsage(year, month)` is the monthly Video SDK total in the Zoom plugin's minutes-calculation guide (anthropics/knowledge-work-plugins). It builds a range from the first to the last day of the month, finding the last day with `new Date(year, month, 0).getDate()`. It lists that range's sessions through `getSessionsInRange`, which calls `GET https://api.zoom.us/v2/videosdk/sessions` with `from`, `to` and `page_size` 300, then fetches each session's participants with `getSessionParticipants` and adds their participant-minutes.

```javascript
const from = `${year}-${String(month).padStart(2, '0')}-01`;
const lastDay = new Date(year, month, 0).getDate();
const to = `${year}-${String(month).padStart(2, '0')}-${lastDay}`;

const sessions = await getSessionsInRange(from, to);

let totalParticipantMinutes = 0;

for (const session of sessions) {
  const participants = await getSessionParticipants(session.id);
  totalParticipantMinutes += participants.totalParticipantMinutes;
}
```